**Allowing a site for fetching also opens it to commands**

An admin who wants Claude to read pages from a site during Chat in Claude Desktop on third-party (3P) may grant more than intended. From version 2.42304.0, commands in the advanced file analysis sandbox, where Claude runs code, can reach that site as well, and by default they do so without approval. Writing the entry so it opens the host to web fetch alone avoids this. The overlap exists because web fetch and the sandbox both read one list, `allowedEgressHosts`.